**When Claude Code assumes the wrong window size on Foundry**

Claude Code on Microsoft Foundry can assume a context window that differs from what the deployed model accepts. From v2.1.323 the default assumption is 1M tokens, which is too large for a model with a smaller limit, so the real window should be configured. Earlier versions assumed 200K, and there a model that accepts 1M needs `[1m]` added to its name in the model variables. Both assumptions apply only when Claude Code can't match the deployment name to a model.